At the start of a new Claude Code plugin, an author has to lay out directories, fill in the `plugin.json` manifest and arrange commands, agents, skills and hooks. Guidance on the standard directory structure and auto-discovery, the manifest's format and fields, file naming conventions and the use of `${CLAUDE_PLUGIN_ROOT}` is gathered in a single skill. Anthropic's plugin-dev toolkit calls that skill plugin-structure.